An aquarium shop sells a TypeScript app that advises customers on water chemistry. It opens its own connection to a server offering sensor tools and care sheets, and a file of hand-written functions copies fields from the server's objects into the shapes that Claude accepts. The maintainer would like to delete that file.

Anthropic's SDK ships client-side MCP helpers for this job. They are functions that convert between Model Context Protocol (MCP) types and Claude API types, intended for developers who manage their own MCP client connection, and they remove manual conversion code. They work alongside an MCP SDK for the language, so both SDKs must be installed. Here that means the Anthropic SDK and the TypeScript MCP SDK:

```bash
npm install @anthropic-ai/sdk @modelcontextprotocol/sdk
```

`mcpTools(tools, mcpClient)` then handles tools, `mcpMessages(messages)` handles prompt messages, and `mcpResourceToContent(resource)` or `mcpResourceToFile(resource)` handles resources such as the care sheets.